Right after moving a warehouse shift-report summarizer to Claude API version `2026-10-21`, a developer sees every request come back with a 400 error. The model ID and prompts are unchanged. A shared helper function, written years ago, still adds `temperature` and `top_k` to each request.

The helper is the cause. API version `2026-10-21` removes three request parameters: `temperature`, `top_p` and `top_k`. A request on that version that includes any one of them returns a 400 error. Because removal in an API version applies to every model, switching to another Claude model does not clear the error.

To fix it, he deletes `temperature` and `top_k` from the helper and searches the code for `top_p` as well. Anthropic's recommended replacement is to omit the parameters and guide the model through prompting, so any preferences about report style go in the prompt.